"Note anywhere the brief was thin" is a phrase in the on-brand content prompt for Claude Cowork that asks Claude to flag what's missing. Missing inputs come back as an explicit list, so you know what to fill in. The alternative it prevents is invented copy that you would have to hunt down in the drafts later.